`mcp_toolset` is the `type` of the MCP connector, a server tool on the Claude API that runs on Anthropic's infrastructure. The string has no date suffix, unlike most Anthropic tool types, and the `anthropic-beta` header carries the version in its place. A request needs one of `mcp-client-2026-11-21`, `mcp-client-2026-09-15` or `mcp-client-2025-11-20`, chosen according to what your platform accepts.